# One Parameter, Four Values: How Claude Models Read `thinking`

A Claude API request can treat the `thinking` parameter, which governs extended thinking, in four ways. It can ask for adaptive thinking, set a token budget, disable thinking, or leave the parameter out. The result depends on the model version.

**Adaptive.** The value `{"type": "adaptive"}` is what to send on Opus 4.6+, Sonnet 4.6+ and Fable / Mythos 5/5.1/5.2. Claude Haiku 5.5 offers adaptive thinking only, enabled by default.

**Budgeted.** Older models take `thinking: {type: "enabled", budget_tokens: N}`, subject to two limits: `N` cannot be under 1024, and it must stay below `max_tokens`. Newer models handle the field as follows.

| Models | Response to `budget_tokens` |
|---|---|
| Opus 4.6, Sonnet 4.6 | Deprecated; use adaptive thinking |
| Opus 4.7 and later | 400 |
| Sonnet 5 and later | 400 |
| Fable / Mythos 5/5.1/5.2 | 400 |
| Claude Haiku 5.5 | 400 |

**Disabled and omitted.** These two options look alike but diverge on recent models. Effort here refers to `output_config.effort`.

| Model | `{"type": "disabled"}` | `thinking` omitted |
|---|---|---|
| Claude Opus 5 | Accepted at effort `high` or lower; 400 at `xhigh` or `max` | Adaptive thinking |
| Claude Opus 5.5 | 400 at every effort | Adaptive thinking |
| Claude Opus 5.6 | 400 at every effort | Adaptive thinking |
| Claude Sonnet 5.6 | 400 at every effort | Adaptive thinking |

The last three rows describe models whose thinking is always on. On all four models, omitting the parameter is equivalent to sending `{"type": "adaptive"}`. Opus 4.8 and Opus 4.7 read the same omission the opposite way, as a request with no thinking.